**`display: "updates"` (beta)**

`display: "updates"` is a `thinking.display` value that makes the Claude API return Claude Fable 5.1's progress updates, the short notes it writes between tool calls. It is in beta and uses the `thinking-display-updates-2026-08-18` header. Inside `thinking`, set:

```json
"display": "updates"
```

The client should then render each non-empty `thinking` block as a status line. The alternative value `"summarized"` returns the same updates along with summarized reasoning.